A team lead may want to know what a group gains by going from single-player to multiplayer AI, and how to get the team ready for the change. Anthropic's Claude Academy addresses both questions in one of its AI Fluency courses. That course, which carries a beta label, is titled "Building effective human-agent teams".